Contractors and permanent engineers at a smart-thermostat maker share one Claude Code configuration, and the platform developer wants contractors to get their own while everyone else keeps a baseline.

The Claude Code Managed Settings API (beta) supports this. Managed settings apply either organization-wide or by group, with a group order, settings for each group, and default settings for everyone else. On an Enterprise Admin API key, `read:claude_code_managed_settings` reads all of these. `write:claude_code_managed_settings` switches between organization-wide and by-group, changes the group order, creates, replaces, and deletes each group's settings, and sets, replaces, and clears the defaults.

She would switch to by-group, create the contractors' settings, and set the defaults, holding the read scope as well to check the outcome. Both scopes act only on the organization the key is created in, and only the primary owner can select them.